**I've been reading `sources.model` from the `anthropic_beta_claude_tag_slack_workspaces` data source as a single object. I assume `sources.instructions` has the same shape?**

It doesn't. In this data source of the Anthropic Terraform provider, `sources` tells you which settings level each setting comes from, and `items.sources.instructions` is the one member that is an Attributes List. The other members (`enabled`, `environment_id`, `guest_policy`, `model` and `reply_mode`) are plain Attributes.

The list matches how Claude Tag instructions work: they add up, and the text of every settings level that sets them is joined. `items.sources.instructions` lists every level that contributes text to `instructions`, broadest first, in the order their text is joined. When no level contributes any text, the list is empty.